An allowlist, meaning an explicit set of permitted commands, is the recommended basis for validating what Claude requests through the Claude API bash tool. The alternative, a blocklist of forbidden commands, misses any command its author didn't anticipate. Because your application runs the shell, it also makes the decision about which commands and which shell operators are permitted.